A developer who writes and ships software can work with Claude directly inside the codebase, with access to the terminal and to git. The Claude desktop app provides a full development environment for that purpose, separate from its Chat and Cowork modes. It is Code mode, known as Claude Code.